**Q: I've worked on plenty of plugin systems where edits only show up later. In anthropics/financial-services, how do I make a change and try it out?**

The development workflow in the repository's CLAUDE.md is short. You edit the markdown files directly, and the changes take effect immediately. To test a slash command, invoke it with the plugin-prefixed syntax:

```
/plugin:command-name
```

Here `plugin` and `command-name` are placeholders for the real names. Commands are the markdown files matching `commands/*.md`. Skills, defined in `skills/*/SKILL.md`, are the third point in the same workflow: they are invoked automatically when their trigger conditions match.